**Help channels for Zoom Team Chat developers**

The Zoom Developer Forum (devforum.zoom.us), GitHub Issues on zoom/chatbot-nodejs-quickstart and Developer Support (devsupport.zoom.us) are the three places where the Team Chat troubleshooting guide of the partner-built Zoom plugin (anthropics/knowledge-work-plugins) sends developers for help. The guide asks that a support request include the Zoom app type (General App OAuth), the full text of the error message, a sanitized code snippet with no credentials, steps to reproduce, and expected versus actual behavior.